Any member of a Slack channel can fix or delete something that Claude Tag has remembered there. If Claude is working from an outdated note, for example, a teammate can look at what is stored and then correct or remove that entry. The way to see the stored entries is to ask in the channel: `@Claude what do you remember about this channel?`